# Decision guide: GitHub review settings alongside Claude Approvals

Claude Approvals posts a check on GitHub pull requests, based on a policy file whose `seats` describe the people who must approve. GitHub has its own review rules, and they count approvals differently from the policy. These questions settle where each requirement belongs.

**How many approvals should the branch rule require?**
No more than one, wherever the **Claude Approvals** check is required. Put any further reviewers in the policy's `seats`. With a higher number in GitHub, a pull request can remain blocked even though the Claude Approvals check has passed.

**What does GitHub count toward its number?**

| Approval | Counted by GitHub |
| :- | :- |
| Claude's approving review | Can count as one approval |
| An author who fills a seat | No |
| An `@claude approve` comment | No |

A branch rule that requires a single approval can therefore be met by Claude's review, so that rule alone doesn't guarantee a human reviewer.

**Where should code owners be named?**
A GitHub branch rule can require review from a Code Owner listed in CODEOWNERS. To express ownership inside the Approvals policy, use a people list in `seats` on the owners' paths.

**Is a stale-approval setting needed?**
Yes, on branches that require approvals. Claude approves one specific commit, and GitHub can keep counting that review until someone or something dismisses it. When Approvals evaluates the next push, it normally asks GitHub for the dismissal, and GitHub can refuse the request. Turn on either **Dismiss stale pull request approvals when new commits are pushed** or **Require approval of the most recent reviewable push**.